**Which signing algorithms for Claude identity assertions? HS256 OK?**

HS256 must be rejected. Enterprise Managed Auth, which auto-connects users on Claude Team and Enterprise plans to your connector, relies on an identity assertion, a signed JWT. Your authorization server should accept only ES256 and RS256, and refuse every other `alg` value, including `none` and HMAC algorithms like HS256. The signature has to verify against a key from the issuer's key set, the one fetched from its `jwks_uri`. Check one more header while you're there: `typ` must be `oauth-id-jag+jwt`. If your JWT library doesn't check that header, check it in your own code.